An open-source maintainer is writing a command-line viewer for Claude organization events, and early testers hold different credentials. She wonders whether the tool needs two code paths.

For the Activity Feed, one path serves both. Once the Compliance API is enabled for an organization, it can be called with a Compliance Access Key, which carries scoped permissions, or with an Admin API key. Both key types support retrieving, filtering, and paginating the shared feed at `GET /v1/compliance/activities`, as long as the key has the `read:compliance_activities` scope. Either key goes in the `x-api-key` header, alongside `anthropic-version`, on requests to `https://api.anthropic.com`.

Her README should note an exception. Organizations on Claude Platform on AWS or Claude Models on Google Cloud (Anthropic managed) don't create these keys. They read the feed with the platform's credentials and base URL (for Google Cloud, the base URL without the workspace).